# Worked example: one Claude Pro account and the Model Improvement setting

Dana subscribes to Claude Pro and also runs Claude Code from that account, so Anthropic's consumer retention rules (the same ones that cover Free and Max) apply to her chats and coding sessions.

**She enables Model Improvement.** This setting allows Anthropic to use her chats and coding sessions to improve Claude. From then on, Anthropic may keep that data in a de-identified format in its model training pipelines for up to 5 years. The period reaches only chats that are new or resumed after the setting was enabled. A conversation that she starts afterward falls under it, and so does an older one that she picks up again. An older chat that she never resumes does not.

**She gives feedback.** Dana presses the thumbs down button on a reply, and later sends a bug report. Each is a feedback submission, and Anthropic retains the data associated with it for 5 years. The number matches the training figure, but the two rules are separate: one is triggered by the setting, the other by submitting feedback.

**She changes her mind.** Privacy settings for model training can be changed at any time, so Dana switches Model Improvement off. Anthropic will now use neither her earlier nor her later chats and coding sessions for future training.

**What stays as it was.** If her data was part of a training run already underway when she turned the setting off, it remains in that run. It also remains included in any models that had already been trained.